`x-api-key` and the key prefix come first when a key-based call to the Claude Compliance API returns a bare 404 `Not found`. The key must be sent in that header, and it must start with `sk-ant-api01-` (Compliance Access Key) or `sk-ant-admin01-` (Console Admin API key). When both checks pass and a single path fails while others succeed, verify that path against the Compliance API reference. A path that does not exist produces the same status, type and message as an unauthenticated request.